**Building a tag inventory without changing data**

An inventory of an organization's Claude project tags needs reads only. Under the prefix `https://api.anthropic.com/v1/organizations/apps`, the beta Admin API gives every tag key through `GET /project_tag_keys` (List Project Tag Keys) and a single key through `GET /project_tag_keys/{project_tag_key_id}` (Get Project Tag Key). The values on a key's list come from `GET /project_tag_keys/{project_tag_key_id}/values`, called List Project Tag Values, and the tags on a given project come from `GET /projects/{claude_project_id}/tags`, called Get Project Tags.